One Claude Compliance API message, `API key has been deactivated.`, is sent with status 401 and type `authentication_error` in two situations: the Compliance Access Key or Admin API key was disabled, or it was deleted. The wording does not reveal which of the two occurred. The difference matters for the fix, because a disabled key can be re-enabled while a deleted key cannot be restored and has to be replaced with a new one.